**Design note: why Agent Skills live on a filesystem**

Agent Skills run in a code execution environment that gives Claude filesystem access, bash commands and the ability to execute code. Each Skill is a directory on a virtual machine. A `skills/pdf/` directory, for instance, might contain `SKILL.md`, `forms.md`, `reference.md` and `extract_fields.py`. Claude moves through these files with the same bash commands that a person would use on their own computer.

Storing Skills as files separates two quantities: how much a Skill contains, and how much of it occupies the context window. This separation enables progressive disclosure, meaning that information loads in stages as it is needed. Metadata (Level 1) is always present from startup. Instructions (Level 2) arrive when the Skill is triggered. Resources and code (Level 3+) arrive only as the task requires. At any moment the window therefore holds just the relevant content.

Within Level 3+, bash serves two purposes with different token effects. Reading `reference.md` brings its text into context. Running `extract_fields.py` brings in the script's output and none of its code. Before either action, neither file costs any tokens.

One consequence for Skill authors is that bundled content has no practical limit. Since an unopened file uses no context, a Skill can include comprehensive API documentation, large datasets or many examples without a penalty for the parts that a task leaves alone. Adding a long reference document to `skills/pdf/` enlarges the directory, but it adds nothing to the context of a task in which Claude never reads that document.